Visitors to a garden center's website keep asking things like "Will this fern survive on a north-facing balcony?" The site's developer built a keyword-matched FAQ box, but it fails whenever a shopper phrases a question in an unexpected way or asks a follow-up.

A back-and-forth exchange like this belongs to the Messages API, the part of the Claude API that sends messages to Claude for conversational interactions. The site's backend posts the shopper's question to this endpoint at `https://api.anthropic.com`:

```
POST /v1/messages
```

If the backend makes direct HTTP requests, each one needs authentication, an `anthropic-version` header and `content-type: application/json`. An official Anthropic client SDK sends those headers automatically. Unlike the Agents, Sessions and Environments APIs, the Messages API is not among the Claude API's beta APIs.